A film production company keeps daily reports in Google Cloud Storage. Its developer has been generating Google access tokens by hand for Claude and wonders which Google addresses to permit.

A `gcp_service_account_key` credential replaces the manual step. It is one of the Bundle credential types in the Claude Tag API, which is in beta and available only to Claude Enterprise organizations. With this type, Claude Tag requests an access token from Google and attaches it to Claude's request.

The credential's `allowed_hosts` field names the hosts that receive the credential, and here it should hold the hosts of the Google APIs that Claude calls. For the stored reports, the setting in the Python SDK is `allowed_hosts=["storage.googleapis.com"]`. Google's token host doesn't have to appear in the list.